# Shutting down a finished project's space

The hackathon at Mei-Lin's fintech company is over, and she wants a script to retire the area where participants kept their Claude API keys.

That area is a workspace, and the Claude Admin API retires it by archiving. In the Python SDK (`anthropic>=1.1.0`), with an `org:admin` OAuth token or an Admin API key:

```python
print(workspace.name)  # confirm the target first
archived = client.beta.organization.workspaces.archive(workspace.id)
print(archived.name, archived.archived_at)
```

Archiving a workspace is permanent, and it revokes every API key in that workspace. A wrong ID could take out the keys of a production service, so Mei-Lin should double-check `workspace.name` before she runs the archive call against a real organization. If her aim were only to pause a key, `client.beta.organization.api_keys.update(key.id, status="inactive")` would be the reversible choice, because `status="active"` turns it back on.